**Q: My NVIDIA OpenShell log from the claude-quickstarts Managed Agents demo shows `NET:OPEN`, `HTTP:`, `http://` URLs and some DENIED lines for api.anthropic.com. How do I read all that?**

`NET:OPEN` is the decision on a connection: which program, host, and port. `HTTP:` is the decision on one request inside an allowed connection.

```
NET:OPEN [INFO] ALLOWED /usr/bin/curl(0) -> api.anthropic.com:443 [policy:claude_managed_agents engine:opa]
```

OpenShell prints `http://` for a request it has decrypted; the connection to Anthropic is still TLS. Ten seconds after each sandbox start you will see lines of the form `DENIED api.anthropic.com:443 [reason:L7 tunnel closed ... because policy changed ...]`. They mark OpenShell's settings reload, not a refused request.